A pull request for a laundromat-monitoring service contains this draft of the table that tells Claude Platform's traffic which internal MCP server to reach:

```yaml
routes:
  - machines: https://10.0.0.12
```

The reviewer flags two mistakes. In the MCP tunnel proxy, the forwarding component of MCP tunnels on Claude Platform (research preview), `routes` is a flat string map, `map[string]string`, so the list dash has to go. Each value must also be exactly `scheme://host:port`, and the port is mandatory. The fixed version:

```yaml
tunnel_domain: <tunnel-domain>
routes:
  machines: https://10.0.0.12:443
```

The bare key `machines` works because `tunnel_domain` is set. No path may follow the port. Since this upstream uses `https://`, the author must also set `upstream.tls.ca_file` or `upstream.tls.include_system_cas` so the proxy can validate its certificate.